To keep a fact for later, a user can tell Claude to remember it, and several items can be given in one request. Claude stores them in a memory that follows the user across AI assistants. Should the user reconsider, a memory that Claude itself saved can be deleted by Claude. That memory is the Configure profile, reached through the Configure Memory plugin in the Claude marketplace.